Wen, an Owner of a research lab's Claude Enterprise organization, spots an unfamiliar plugin and is about to survey the staff: who made it, what does it touch, and does anyone use it?

One row of the inventory table answers that. On Claude Team and Enterprise plans, the table is on the **Inventory** tab of **Plugins & skills**, or the **Plugins** page, in **Organization settings**. Its columns include:

- **Name**: the item's name, plus the creator for an item a member created
- **Source**: the marketplace or repository it comes from, or **Member**
- **Capabilities**: the connectors and tools it uses
- **Audience**: who can use it, such as everyone or specific groups
- **Users (30d)**: how many people in the organization used it in the last 30 days

The row also has **Security scan** when security scanning is on, and **Version** otherwise.